**A server named in `managedMcpServers` that plugins still cannot connect (Claude Desktop on 3P)**

An administrator of a third-party (3P) Claude Desktop deployment may find that a remote MCP server appears in `managedMcpServers`, yet the plugin allow list still keeps it out. This happens when the entry's `transport` is `policy-only`, because such an entry gives its server no allowance. The fix is to add a `serverUrl` pattern matching the server's URL to the allow list, which is the key `allowedPluginMcpServers`, supported from version 2.2553.0.

```json
{"serverUrl": "https://*.example.com/*"}
```